**When a shift's output lands on the wrong day**

One day looking bad and the next looking good can be the result of assigning a cross-midnight shift to the wrong date, which shifts an entire shift's output. A three-shift plant always has such a shift, beginning on one calendar day and finishing on the following one. Claude for Manufacturing's `daily-production-report` skill handles this through a per-site `production_day` attribution rule, set to either the shift's start day or its end day, and has the report name the convention applied.